An escalation, a pivot or a major decision calls for a one-off message, which Anthropic's stakeholder-update skill labels Ad-hoc. News of a feature or product going out, with its details and impact, falls under Launch. Trends, milestones and strategic alignment at a higher level belong to Monthly, while routine progress, blockers and next steps belong to Weekly. These are the four update types that the skill, found in the Product Management plugin, distinguishes.